**How long is Claude Code in Action? And do I get anything for finishing?**

Plan on about 1 hour. Claude Code in Action, the Claude Academy course on long and hands-off Claude Code sessions, is made up of 9 lessons and includes 1 quiz. Finishing it earns you a completion badge. Within that hour, the lessons cover how to steer Claude Code, configure it, automate repeated work, and verify and share the results.